One API call can cover both a policy decline and a second attempt on another model, with no retry written by the application. The Claude API does this only when asked, since a refused request otherwise just ends. For `claude-fable-5-2` (Claude Fable 5.2), asking by default is the recommended practice. The mechanism is the beta server-side `fallbacks` parameter. Batches API requests cannot carry it. Amazon Bedrock, Vertex AI and Microsoft Foundry lack it, and Claude Platform on AWS is not listed as supporting it, so `BetaRefusalFallbackMiddleware` on the client serves there instead.